**Preparing a `between_tools` app for Claude Sonnet 5.6**

An app that skips up-front thinking by sending `between_tools` as its `thinking.type` needs a change ahead of any move to Claude Sonnet 5.6, because that model answers such Messages API requests with a 400 error. Anthropic's guidance, published December 21, 2026, is to hand the choice of how much reasoning precedes a reply over to Claude itself. The value that does this is `adaptive`, and it should be in place as the `thinking.type` before the app starts calling `claude-sonnet-5-6`.